# Support reply: 403, 404 and a blank owner on transcript requests

> Our script pulls cloud session transcripts from the Compliance API. We first got 403 on everything, now some sessions give 404, and successful responses show no owner email. What is wrong?

Thanks for the details. These are three separate issues.

**The 403.** Your first attempt used a key beginning `sk-ant-admin01-`. That is an Admin API key, and the session endpoints answer it with 403 Forbidden. You need a Compliance Access Key with the `read:compliance_user_data` scope. The endpoints are available only to Claude Enterprise organizations, where they support eDiscovery (electronic discovery) exports and data loss prevention enforcement. Coverage of some products is in beta. A correct request looks like this:

```bash
curl --fail-with-body -sS \
  "https://api.anthropic.com/v1/compliance/apps/sessions/remote/cse_01WpQrStUvXyZaBcDeFgHjK6/messages" \
  -H "x-api-key: $ANTHROPIC_COMPLIANCE_ACCESS_KEY" \
  -H "anthropic-version: 2026-10-21"
```

**The 404s.** Your IDs may be fine. The messages endpoint returns 404 Not Found when a session does not exist, and equally when it is `pending`, when it has been deleted, or when it belongs to an organization that your key cannot read. Consider all four causes before you assume a typo.

**The blank owner.** This is expected. Each transcript response includes a `session` envelope with metadata, and on this endpoint three of its values are always `null`: `user.email_address`, `started_by_user` and `claude_project_id`. Read them from the remote session list endpoint, `GET /v1/compliance/apps/sessions/remote`, and match entries to transcripts on the session `id`. The envelope's `scheduled_task_id` is different: it holds the same value that the list endpoint returns, so either response will do.